A small shop's email-sorting script calls Claude Haiku 5.5 on the Messages API without saying how hard the model should work. The developer wants to test a more thorough setting and needs to know the baseline being compared against.

The control is effort, a setting that trades cost for intelligence, and the default effort level on Claude Haiku 5.5 is `medium`. The script's current results are therefore `medium` results, and `high` is a step up from them. One caution applies if the script holds long cached conversations: in Anthropic's test on Claude Haiku 5.5, a top-level change from the default to `high` in a conversation of about 101,000 tokens read only the 20,000-token system prompt from the cache and rewrote 81,000 tokens. A per-message effort change read all 101,000 tokens and wrote none.